Pause automated sync before adding the egress gateway, the proxy between sandboxes and the internet, to self-hosted Claude Managed Agents on Kubernetes under a tool such as Argo CD. Left on, sync can revert your edits and bring stopped components back up. Resume it once everything is running and the tool's source agrees with what you deployed. Then build from the top of the installed release's archive, reusing the deployment's `PLATFORM`, `REGISTRY`, and `TAG`. The result is the `cma-egress` image:

```bash
docker buildx build --platform "$PLATFORM" -f kubernetes/egress/Dockerfile -t "$REGISTRY/cma-egress:$TAG" --push .
```